Eager input streaming is enabled by `eager_input_streaming: true` on a tool definition and delivers that tool's input fragments as Claude generates them. It is offered for all models on these platforms:

- Claude API
- Claude Platform on AWS
- Claude Models on Google Cloud (Anthropic managed)
- Amazon Bedrock
- Vertex AI
- Microsoft Foundry

Two exceptions apply. Older Bedrock deployments (Opus 4.5 / 4.6, Sonnet 4.0 / 4.5, Haiku 4.5) have returned a 400 on the field, and a proxy or gateway in front of the API may reject it.